Whenever the produce supplier's system hiccups, a restaurant's kitchen-ordering app throws away the chef's session and starts a fresh one to force a reconnect. The chef finds herself in a new conversation each time.

Claude Managed Agents (beta) makes that workaround unnecessary. After a connection or authentication failure on an MCP (Model Context Protocol) server, the session stays usable, and the connection is tried again the next time the session moves from `session.status_idle` to `session.status_running`.

The `session.error` event names the server in `mcp_server_name`, and the response is the developer's decision. The app can block further interaction, trigger a credential rotation, or carry on without that server's tools. This kitchen app might pause ordering while the supplier is unreachable, rotate the credential after an `mcp_authentication_failed_error`, and keep going when only its optional weather server fails.